Where the models are hosted and whose terms govern them are two points an organization may check before choosing Claude through Microsoft. The September 24, 2025 launch announcement addressed both in one sentence: "Anthropic models are hosted outside Microsoft-managed environments and subject to Anthropic's Terms and Conditions." That statement concerned Claude as offered in Microsoft 365 Copilot.